**Turning off Claude Code's Artifact tool**

*I have an old note saying `disableArtifact` is how you stop Claude Code from publishing web pages. Is that still the right key?*

It still turns the tool off, but `disableArtifact` is deprecated. The Artifact tool publishes session output as a private web page on claude.ai, and the current way to disable it from a settings file is to set `enableArtifact` to `false`.

There is also an environment variable, `CLAUDE_CODE_DISABLE_ARTIFACT`. Setting it to `1` turns the Artifact tool off, and once it is set, no settings file can turn the tool back on:

```bash
export CLAUDE_CODE_DISABLE_ARTIFACT=1
claude
```